A developer who builds a front end in React or Next.js and wants the web app to feel responsive can look in the Claude marketplace for a plugin aimed at that goal. That plugin is called Smooth UX, and its author is Thinh Le. React and Next.js are the two front-end technologies that its listing names as the intended target.